"Am I actually ready to lead other teachers on this?" a third-grade teacher wonders after her department head suggests she run a workshop about AI. She completed AI Fluency for pK-12 Educators on Claude Academy last term and is unsure whether that counts as enough preparation.

It is the preparation that the facilitator course expects. AI Fluency for pK-12 Educators supplies three things: the 4D Framework, the guardrails, and the judgment to use AI well in one's own practice. Claude Academy's AI Fluency for pK-12 Train the Trainer course builds on exactly that foundation. Since she already has it, she can go straight to the Train the Trainer course, which adds the materials for leading colleagues through the same journey. A teacher who has not completed the main course should take it first.